**Secrets, records and keys: what each vault removal operation touches**

In Claude Managed Agents (beta), a vault groups the credentials of one end user. Each credential has a secret payload, such as an access token, a record describing it, and a key that identifies it. The key is `mcp_server_url` for a credential that authenticates to an MCP server and `secret_name` for an environment variable credential. The removal operations differ in which of these parts survive.

| Operation | Scope | Outcome |
| --- | --- | --- |
| `POST /v1/vaults/{id}/credentials/{cred_id}/archive` | One credential | Secret payload purged; key stays visible and is freed |
| `POST /v1/vaults/{id}/archive` | The vault and all its credentials | Secrets purged; records retained for auditing |
| Delete | A vault or a credential | Hard delete; record not retained |

Both archive calls purge secret material, so keeping the history does not mean keeping the token. What separates archiving from deleting is the record, and that is why archiving is the right operation whenever an audit trail is needed.

The freed key matters because `mcp_server_url` and `secret_name` are structural fields, locked after creation. Once a credential is archived, its key can still be read on the old entry, and a replacement credential can use the same value.

Archived entries can look as though they have vanished, because list operations for vaults and for credentials leave them out by default. Passing `include_archived=true` brings them back into the results, which are paginated and ordered newest first. No parameter does the same for deleted entries, since their records no longer exist.